Every morning, Diego scrolls through his team's bug channel and tags Claude under each new report by hand. On days he is out, the reports wait.

Claude Tag supports standing work, meaning Claude acts on new reports without being tagged. The condition is that Respond automatically is turned on for the channel. Diego then sends one instruction message, for example asking Claude to try to reproduce every new bug report in the channel. From then on, Claude tries to reproduce each new report and posts one of two things: a draft pull request, or an account of what it tried. Pull requests are opened under Claude's own GitHub account, so branch protection and review apply, and an engineer decides whether each one merges.